**Q: My friend sees "No account needed" when connecting an app to Claude. I don't. Why?**

Signing up for an app while connecting it to Claude is in beta, is offered by only some apps, and works on the web and in Claude Desktop. "No account needed" and "Continue with Claude" stay hidden in four cases:

- You're on Claude Mobile.
- You're in an Enterprise organization.
- The app first asks for a setup detail, such as a region.
- The app is already in your connectors list, even from an attempt you never finished. Remove it and connect again.

If you're still stuck, look at the app's own login page. When it has a "Sign in with Claude" button, you may be able to use that.